**"You cannot access this right now" during Claude Desktop sign-in**

"You cannot access this right now" is the title of a Microsoft page that the browser can show while a Claude Desktop user signs in to Claude for Government, sometimes in one browser but not in another. Microsoft Entra ID displays it when one of the agency's Conditional Access policies blocks the sign-in, for example a policy limiting which browsers, devices, or locations can sign in. The refusal happens before the sign-in reaches Claude for Government, so nothing in the app or the Claude for Government portal changes it.